# Lifetimes of MCP tunnel tokens in Claude Enterprise

A Claude Enterprise MCP tunnel uses two kinds of token, and both expire. An Owner creates them on the tunnel's page in claude.ai, which works only while API key creation is turned on. Each token is visible once, at creation, so the Owner copies it then and passes it to the engineer through the organization's secrets manager.

The shorter-lived decision concerns the setup token, which lets its holder add or revoke a certificate authority (CA) on the tunnel. After the Owner clicks **Create setup token** under **Setup tokens** and enters a name, the token is good for 1 day, unless 7 days is selected under **Expires in**. Some deployments never get one: if the engineer brings their own server certificate or their own CA, the Owner skips the step. The engineer chooses the certificate option and therefore tells the Owner whether a setup token is needed.

The connect token carries a different power. Any tunnel client that connects with it can receive any request for the tunnel. To make one, the Owner clicks **Create connect token** under **Connect tokens**, supplies a name, and picks a lifetime under **Expires in**. The Owner then records the expiry date so that it can be tracked.

Naming matters when one tunnel has several installs. For another install of an existing tunnel, the Owner doesn't create a tunnel again. The Owner opens the existing tunnel's page and names the new connect token for that install.

One more recurring task applies to teams that supply their own server certificate for the proxy, `mcp-proxy`, to keep the CA key out of the deployment. They create a dedicated CA, and renewing the certificate is their responsibility.